`auto`, as a permission policy in Claude Managed Agents (beta), judges calls one at a time instead of applying a fixed answer to a tool. Before a call runs, the server weighs context such as which tool it is, the call's input, the agent's earlier calls, and what you have asked for. Two calls to one tool can therefore end differently. A call found safe is allowed just as `always_allow` would allow it, and a call with no determination waits for approval as under `always_ask`.